Twenty-nine days is the period in which results from the Message Batches API can be downloaded, and after it they are no longer available. A download deadline calculated from the time processing finished (`ended_at`) would fall too late, because the period is already running while the batch is processed. The correct starting point for the calculation is the batch's creation time, `created_at`.